The customer-inquiry-intake skill, part of the Claude for Manufacturing plugin, reads a customer's RFQ (request for quotation) in whatever shape it arrived. That may be a PDF drawing package, a 40-line spreadsheet, a portal export, a phone photo of a marked-up print, or a forwarded thread where the real requirement sits four messages down. From any of these it pulls specifications, quantities and dates into one consistent intake form, and each field on the form can be traced to the file and page it came from.